Once a quarter, a regional bus operator's analyst runs a Python script that asks Claude for an exhaustive ridership review. She reads the result only when it is complete, and she wants room for a very long answer without writing code for partial output.

A large `max_tokens` should be paired with streaming or the Message Batches API. The Anthropic Python SDK can stream the request and consume the events itself:

```python
client = anthropic.Anthropic()

with client.messages.stream(
    max_tokens=128000,
    messages=[{"role": "user", "content": "Write a detailed analysis..."}],
    model="claude-sonnet-5",
) as stream:
    message = stream.get_final_message()

print(next(block.text for block in message.content if block.type == "text"))
```

`get_final_message()` returns the complete `Message`, the same object that a non-streaming call gives. The last line walks through `message.content` and prints the text of the first block whose `type` is `"text"`. This example uses `claude-sonnet-5` with `max_tokens=128000`.